A student has just written the class that connects Claude to a browser. He wants to check that page loading and his list of allowed sites work, without sending a request to Anthropic each time he fixes a typo.

The beta browser toolset (`browser_toolset_20260801`) in the Anthropic Python SDK can be tried without the API. He builds a `BetaToolUseBlock` by hand and passes it to `tool_result()` on his driver instance, here called `browser`:

```py
from anthropic.types.beta import BetaToolUseBlock

result = browser.tool_result(BetaToolUseBlock(
    type="tool_use", id="toolu_1", toolset_name="browser",
    name="navigate", input={"url": "example.com"},
))
```

The `name` selects the member tool to run. `tool_result()` also runs his policies, such as `url_policy` on `navigate`, and his `confirm` approval callback, so the test covers those checks as well. A refusal or failure comes back as an `is_error` result, which he can provoke with an address that his policy rejects.